**Q: What does Claude Mythos 5.2 cost per token, and is there a cheaper way to run a big pile of requests?**

The base price for Claude Mythos 5.2 is $8 per million input tokens and $40 per million output tokens, matching Claude Fable 5.2. For bulk work, the Batch API takes 50% off both sides, which works out to $4 per million input tokens and $20 per million output tokens.

As an example, a job with 10 million input tokens and 1 million output tokens costs $80 + $40 = $120 at base rates, or $60 through the Batch API. Your organization needs verification through one of Anthropic's verification programs before it can use Mythos 5.2.